Printed text from a hook script can end up in Claude's context in Claude Code. This happens when the script exits 0, Claude Code treats its stdout as plain text, and the hook is attached to a suitable event: a prompt being submitted, a typed command expanding into a prompt, a session beginning or resuming, or the session's model having changed. Those events are named `UserPromptSubmit`, `UserPromptExpansion`, `SessionStart`, and `PostModelSwitch`.